**Architecture sketch: an observer key and an operator key**

An internal admin console for Claude Enterprise has two services. The observer renders status pages, and the operator carries out changes. Each gets its own Enterprise Admin API key, with scopes (permissions) divided as follows.

**Members (Admin API user management).** The observer holds `read:members` to list and look up members and invites and to read roles with their permissions. The operator holds `write:members` for role changes, removals, creating and withdrawing invites, and the beta ability to sign members out everywhere.

**Plugins API.** `read:plugins` lets the observer read plugins and their settings and download plugin files. `write:plugins` lets the operator upload plugins and versions, pick the version served to members, alter installation settings, and delete plugins, including members' personal ones.

**Claude Tag API.** Claude Tag is Claude working as a teammate in Slack, and a Bundle is a named set of access, such as connectors and repositories, available to Claude in a Slack channel or workspace. The observer reads Bundles and Slack settings with `read:claude_tag`. The operator uses `write:claude_tag` to set up and remove channels, change settings, attach and detach Bundles, and edit a Bundle's instructions, repositories, plugins, credentials, and domains.

**IP allowlist (Admin API, beta).** The observer takes `read:ip_allowlist`. The operator takes `write:ip_allowlist`, which reads the allowlist as well as replacing it.

The allowlist is the only place where the operator's write scope includes reading. Elsewhere the operator cannot call read endpoints unless the matching read scope is also selected.